**One rule for reading and changing the same files**

Letting Claude both read and modify a set of files in Claude Code takes a single permission rule, not a pair. Read access to a path comes along automatically when editing that path is allowed, so a matching `Read(...)` entry would add nothing. The rule that does both jobs is an `Edit(...)` allow rule with a path pattern, such as `Edit(/src/**)`.